A marketing manager asks how many customer accounts fall in each industry, and she would like subtotals rather than a raw list of rows. SOQL, the Salesforce query language, has these aggregates, as listed in the salesforce plugin's API reference in Anthropic's claude-tag-plugins repository: `COUNT()`, `COUNT(field)`, `COUNT_DISTINCT(field)`, `SUM()`, `AVG()`, `MIN()` and `MAX()`. The analyst building her report needs to expect a different response shape. With `GROUP BY`, the records come back as `AggregateResult`, and their fields are aliased as `expr0`, `expr1` and so on, or by an alias given in the `SELECT`. For subtotals, he can use `GROUP BY ROLLUP(...)` or `CUBE(...)`.

```
SELECT Industry, COUNT(Id) FROM Account GROUP BY Industry
```